**Briefing: "The Financial Services Guide to Building Autonomous AI Agents"**

"The Financial Services Guide to Building Autonomous AI Agents" is a guide published on claude.com, in the guides area of the site's resources. It is listed as a 33-minute read.

*Stated purpose.* The guide sets out to demonstrate how to build AI agents that are secure and scalable.

*The models.* The agents are built using Claude. The guide introduces Claude as "Anthropic's family of state-of-the-art foundational models designed for safety and reliability." That description is the guide's own wording, and it refers to the Claude family as a whole.

*The infrastructure.* Deployment runs through Amazon Bedrock, which the guide characterizes as "fully managed generative AI infrastructure." Claude supplies the models, and Amazon Bedrock is the route through which they are deployed.

*The audience.* Financial institutions are the intended readers. The guide addresses them with a question: "Ready to move beyond AI experiments to production-scale deployments that meet the compliance, security, and performance standards your financial institution requires?" The question contrasts two stages, experimenting with AI and deploying it at production scale, and it names three kinds of standards that the second stage has to satisfy: compliance, security and performance.